`token-weather` and `replay-theater` are two of Anthropic's sample mods for Claude Code, a mod being a plugin of JavaScript or TypeScript event handlers. `token-weather` draws a forecast of your context window above the prompt. `replay-theater` adds a `/replay` command, which steps through the file edits Claude made in the last turn. Both are shared as they are, without support, in the `claude-code-playground` repository, and both run with your permissions.